The Theme examples plugin for Claude Code desktop treats git worktrees and submodules differently. A session in a linked git worktree takes the theme of its project, and a theme applied or cleared there is the project's. A session started inside a submodule keeps a theme of its own folder. Where the project is a folder below the top of its repository and the session starts at the top of the worktree, the session takes the theme of the repository's top folder, and a theme applied there is saved for that top folder.